**What are the clicks to set up a new workspace in the Claude Console?**

First make sure you're an organization admin, because only that role can create workspaces on Claude Platform. Then follow these steps:

1. Go to the Workspaces page at `platform.claude.com/settings/workspaces`.
2. Click **Create workspace**. This opens the Create workspace page at `platform.claude.com/settings/workspaces/new`.
3. Enter a workspace name and select a color, which identifies the workspace visually.
4. Click **Create workspace** to finalize.

The same button label appears twice: the first click opens the form, and the second one creates the workspace.